**Keeping a Zoom meeting's main session open while groups meet**

Leave the host or a bot behind when everyone else goes into breakout rooms. One remaining participant is the safeguard against a specific risk: a main session that empties out during breakouts may be closed once a timeout passes. The warning says the session "may close", so closure is a possibility rather than a certainty. This advice comes under the heading "Session Timeout" in the breakout-rooms reference of the meeting-sdk skill, part of the partner-built Zoom plugin for Claude in anthropics/knowledge-work-plugins.